# Code review: a Claude Code plugin prepared for a git marketplace

The pull request under review adds a plugin named `deployer` to a team's git-hosted marketplace. The author's summary:

```text
plugin.json component paths:  ../shared-utils   .\commands\deploy.md
a hook script reads:          ../shared
package.json dependencies:    one registry package, one GitHub dependency
lockfile:                     bun.lock
```

**`../shared-utils`.** Claude Code rejects any component path that resolves outside the plugin root, whether `plugin.json` or a marketplace entry declares it. Users would see `path escapes plugin directory`, and the plugin would load without this component. Move the files inside the plugin.

**`.\commands\deploy.md`.** This path stays inside the plugin, but on macOS and Linux Claude Code rejects a component path with a backslash anywhere in it, so the command would load on Windows only. Write `./commands/deploy.md`.

**The script that reads `../shared`.** At install, Claude Code copies this plugin into `cache/<marketplace>/<plugin>/<version>/` and runs that copy. Files outside the plugin directory are left behind, so the read will not find them.

**The GitHub dependency.** Claude Code installs a cached plugin's Node.js packages automatically only when every dependency is a registry package pinned in the lockfile to an exact version. One git, GitHub, folder, workspace, or linked dependency means the plugin gets no install at all. Check as well that the lockfile's download links use `https`; the exception is a link to the installing user's own default npm registry.

**`bun.lock`.** Claude Code runs the matched lockfile's package manager from the user's PATH and doesn't try another lockfile if that tool is missing. An npm lockfile reaches the most users. If this plugin is later distributed through an npm source, use `npm-shrinkwrap.json`, since npm excludes `package-lock.json` from published packages.